A neighborhood bakery pays a freelancer to build an agent that turns tomorrow's orders into a baking schedule. The brief has one firm line: nothing elaborate, and keep the bill small.

If the freelancer builds it in Claude Managed Agents (beta) on the `multiagent_20261001` type, one default works against that brief. Dynamic workflows, runs in which agents work through a job with many pieces, are enabled unless turned off, and every agent in a run uses tokens. The configuration should include:

```json
"workflows": {"type": "disabled"}
```

This value is the right one whenever the user has said not to use workflows or has asked to keep the agent's cost down. The bakery's agent also qualifies for a second reason: simple agents should have workflows left off. Later updates that omit `workflows` keep it disabled, but an update sending `workflows: null` enables it.